A junior accountant sees a minus sign next to an ETH row in his firm's reconciliation results and cannot tell whether the books are overstated or understated.

In TRES Finance reconciliation, as described by the tres-recon-gaps skill in the TRES Finance plugin for Claude Code, the number comes from a subtraction:

```
gap = calculatedBalance − historicalBalance
```

The sign shows the direction. A positive gap means the ledger has more than on-chain. A negative gap means the ledger has less than on-chain.

His minus sign therefore says the ledger records less ETH than the chain shows. If, for instance, `calculatedBalance` were 10 and `historicalBalance` were 12, the gap would be −2. With the two values swapped, the gap would be +2 and the ledger would hold the larger figure.